**Does `workers_polling` count every process that polls the queue? Our custom worker polls constantly and the dashboard shows zero.**

It doesn't count all of them. In the work queue stats for a Claude Managed Agents (beta) self-hosted environment, `workers_polling` reports workers that polled in the last 30 seconds, and it includes only those that send the `Anthropic-Worker-ID` header when they poll for work. A worker you wrote yourself that omits the header leaves the number at 0.

Add the header to your poll requests, then read the stats again at `GET /v1/environments/{environment_id}/work/stats`. Make that call from outside the worker host with your organization API key.